On the wall screen of a courier dispatch center, managers want the latest hour of Claude usage at the top, with the hungriest workspace listed first in every hour. The developer has started writing a two-level sort.

That sort is unnecessary, because the Usage and Cost Analytics API (beta) already returns this arrangement. When a request sets both `time_bucket_width` and `order_by=time`, rows arrive one time bucket after another, beginning with the newest. Inside each bucket, the largest rows lead.

```text
GET /v1/organizations/analytics/usage?starting_at=2026-09-01T00:00:00Z&ending_at=2026-09-02T00:00:00Z&time_bucket_width=1h&order_by=time&group_by[]=workspace_id
```

A second screen that reads forward from midnight adds `order=asc`, which puts the oldest bucket first. The largest rows still come first within each bucket. Direct HTTP requests need the `anthropic-beta: analytics-usage-cost-2026-08-24` header and an `anthropic-version` header.